**Claude Code timed out starting up in VS Code. How do I retry?**

Send a message. In the Claude Code VS Code extension, sending a message is how you try again after `Claude Code didn’t finish starting in time`, the error shown when the Claude Code process didn't report in time that it was ready and the extension stopped it.

Sign-in is the exception. If the error appeared while you were signing in, select the sign-in method again instead. On the sign-in screen, the same timeout starts with `Subprocess initialization did not complete within` followed by the time limit. Slow plugins, MCP servers, hooks, disks, or network can each cause the timeout.